**I always just type `localhost:6274` into the browser to open the MCP Inspector. Why do people keep telling me to use the link from the terminal?**

Because the printed link carries the session token. The Node server behind the MCP Inspector web client can spawn processes on your machine, so it protects every `/api/*` route with a token that belongs to that particular launch. When you start the Inspector, the launcher prints a URL with the token already in it. Open that URL instead of typing `localhost:6274` from memory. The token is per launch, so look at the terminal output each time you start the Inspector and use the URL it shows.